When the user works in-house, the `cold-start-interview` skill of the privacy-legal plugin in Anthropic's claude-for-legal repository tells Claude to ask for the full escalation matrix. That covers four points: who the GC/CLO (general counsel or chief legal officer) is, the reporting line of the DPO (data protection officer), when to loop in Security for a breach, and when something goes to the business.